An SSO/SCIM email mismatch occurs when OneLogin sends Claude one email value through SAML at single sign-on and a different one through SCIM provisioning. The two must send the same value. When people have login failures after they were provisioned, this mismatch is the issue to check. It concerns Enterprise plans and eligible Console organizations, the only ones where SCIM is available. Mapping the email attribute in Entitlements to the same OneLogin field as SAML keeps the values aligned.